**SuperBooks + Claude: which reports?**

The SuperBooks connector, listed in the Claude marketplace, lets Claude pull financial reports from your own SuperBooks bookkeeping account. The listing names eight: profit & loss, burn rate, runway, spending, revenue, balances, top customers and recurring expenses. In practice, a small team could ask Claude for its burn rate and runway in one conversation, while a freelancer might ask which customers rank at the top or which expenses keep recurring.